After an outage, an operations manager asks which vendors are connected to the incident. The answer is scattered: one report names a subcontractor, a contract links it to a supplier, and an email ties the supplier to the failed part. Her search tool returns relevant passages but never joins them. The Claude Cookbook guide "Knowledge graph construction with Claude" addresses this case. When no single document holds the answer, RAG retrieval (fetching passages that match a question) won't chain the facts together. A knowledge graph will. Each entity, such as a vendor or an incident, becomes a node, and each typed relation becomes an edge. A question that needs several reasoning steps then turns into walking from node to node. "Who works with people who worked on project X" is another question of the same shape.